**I want people using my quiz artifact to be able to use Claude right on the page. What do I need to configure, and does all their usage land on my account?**

Just ask in the conversation to add Claude to your artifact. After that, people can use Claude inside the artifact, the interactive page Claude built for you, and there is nothing to set up. Their usage doesn't land on you either. Each person's use of Claude inside the artifact counts toward that person's own plan, the same way any other message they send would. So if ten teammates use Claude within your quiz, each one's activity is counted against their own plan.